**Moving from the Claude Enterprise reports to `/analytics/cost`: new key? New headers?**

Keep your key. One header is new, because the Usage and Cost Analytics API is in beta:

```
anthropic-beta: analytics-usage-cost-2026-08-24
```

Much of what you built for the legacy `usage_report`, `cost_report`, `user_usage_report` and `user_cost_report` endpoints still holds:

- the earliest date, the 456-day lookback and the 31-day span
- filter and dimension names and their values
- the `actor` fields for users
- metric and amount fields
- `data_refreshed_at`
- the pagination cursor rules
- the organization-level rate limit

Two exceptions apply to names and values. The `user_ids[]` filter becomes `actor_ids[]`, and the Claude Tag product value changes from `claude-tag` to `claude_tag`.